Halfway through a session, a 3D-printing assistant on Microsoft Foundry discovers that the user has a laser cutter too, and it needs a tool nobody declared at the start. Editing the top-level `tools` array could be an edit under preserved thinking, which checks that what precedes a replayed `thinking` block is unchanged.

Inline tool definitions, beta `inline-tools-2026-09-15`, let the app define the tool inside a message, an append-only form. The beta is documented for four platforms: the Claude API, Claude Platform on AWS, Claude Models on Google Cloud (Anthropic managed) and Microsoft Foundry. This deployment is covered.

Claude in Amazon Bedrock (`bedrock-mantle`) and Google Cloud Vertex AI are not on that list. If the product expands to them, the team can look at by-reference tool changes (`mid-conversation-tool-changes-2026-07-01`), which are documented there.